Anthropic's article "Onboarding Claude Code like a new developer: Lessons from 17 years of development," about Brendan MacLean's work on Skyline at the MacCoss Lab, argues that building and maintaining a context layer carries particular weight for open source projects. The context layer is the recorded, maintained project knowledge that Claude can draw on. The article gives three reasons: such projects have no onboarding budget, no institutional memory beyond what gets written down, and no guarantee that any contributor will still be around next year.